**Choosing between switching a rule off and changing its outcome**

Claude Approvals policy rules handle conditions in two ways. When a rule should apply only while something is true, such as a pull request being large, the condition goes in the rule's `if` key, which is `true` when left out. When a rule should give a different outcome under some condition, the alternatives go in the `override` list, each entry pairing a condition with a verdict. The outcome itself, Claude's action plus the approvers required, is the map named `verdict`.

```yaml
# in .claude/approvals.yml, under rules
  - purpose: "A large change takes two people."
    paths: ["src/**"]
    if: "pr/files_changed > 50"
    verdict: { claude: comments, seats: 2 }
```